Tissue samples from a surgical trial will move to a university freezer across town once enrollment closes, and the lab manager has been asked what details the protocol writer needs from her. The FDA/NIH clinical protocol template in the clinical-trial-protocol skill (Anthropic's anthropics/healthcare repository) lists them in Section 10.1.4, "Future Use of Stored Specimens and Data".

The protocol should specify the location or locations where specimens or other data will be maintained, if other than the clinical site. It should state how long they will be stored and whether the site's Institutional Review Board (IRB) will review future studies. It should also describe confidentiality protections for any future studies with the stored material. The template's examples are that specimens will be coded, bar-coded or de-identified, and that identifying information will be redacted from audio recording transcripts.